A developer deciding which permissions a Zoom app needs for the Team Chat API can start from two scopes that the Zoom plugin for Claude names as common:

- `chat_message:write`
- `chat_channel:read`

The list is presented as common scopes for that API rather than as every scope available. It appears under the heading "Team Chat API" in the scopes reference of the plugin's team-chat skill. The Zoom plugin is partner-built, and the file is at `partner-built/zoom-plugin/skills/team-chat/references/scopes.md` in the anthropics/knowledge-work-plugins repository on GitHub.